**Q: I run the filesystem MCP server through npx. What do I change so that it runs inside Anthropic Sandbox Runtime?**

Restricting Model Context Protocol (MCP) servers is a key use case of Anthropic Sandbox Runtime (`srt`), and the change is made in `.mcp.json`. An unsandboxed entry has `"command": "npx"` and `"args": ["-y", "@modelcontextprotocol/server-filesystem"]`. Set the command to `"srt"` and move `npx` to the front of the arguments:

```json
{
  "mcpServers": {
    "filesystem": {
      "command": "srt",
      "args": ["npx", "-y", "@modelcontextprotocol/server-filesystem"]
    }
  }
}
```

The restrictions that the server runs under are then configured separately, in `~/.srt-settings.json`.